A program entry is one value inside the `programs` field of a Claude Platform user profile, the record a platform keeps for one end customer. The entry reports whether an Anthropic program, such as the Cyber Verification Program, applies to that profile. The platform retrieves the user profile and reads the entry, which shows the program in effect only when it is an object whose `status` is `active`, as in this excerpt:

```json
{ "programs": { "cyber": { "status": "active" } } }
```

An object with `pending` or `rejected`, or an entry of `null`, does not show the program as applying.